**What happens if a Claude stream goes silent?**

*Using the Anthropic TypeScript SDK. Since `timeout` doesn't end a started stream, would a stalled one hang forever?*

Not with default settings. A stream that has started fails once 5 minutes pass with no data. A separate option, `streamIdleTimeout`, controls this limit. It takes milliseconds, or `null` to remove the limit, and you can set it on the client or on an individual request.

This client gives up after one minute of silence:

```typescript
import Anthropic from "@anthropic-ai/sdk";

const client = new Anthropic({
  streamIdleTimeout: 60 * 1000
});
```

If you raise the value on Node.js, account for the 5-minute limit in Node's own `fetch`, which needs to be raised separately.